During a long playoff night, the editor of a fantasy-hockey newsletter keeps asking the agent for more player comparisons. Suddenly each follow-up returns a 400, though the wording is no different from earlier ones. The developer had put a five-dollar ceiling on the session.

That ceiling is the session's budget in Claude Managed Agents (beta, header `managed-agents-2026-04-01`). When a session with async tools reaches its budget, the API rejects a `user.message` event, the event that carries a user's message, with the status 400. Rephrasing the message doesn't address the cause.

Two fixes exist: raise the budget or remove it. A budget's amount is in cents, so the five-dollar ceiling is "500", and a ten-dollar one is "1000". Other causes of a 400 on `user.message` include a disallowed inference geography, so the developer should confirm that the budget was reached.